Can a Terraform provider block for Claude Platform on AWS leave out the workspace, the region or the account? It can't. The Anthropic Terraform provider requires four arguments on this platform, as in the block below for account `123456789012` in `us-west-2`. The workspace ID goes in `workspace_id`, the account in `aws_account_id`, the region in `aws_region`, and the value `"aws"` in `platform`. This differs from Claude Managed Agents on Amazon Bedrock, where `workspace_id` may be omitted.

```hcl
provider "anthropic" {
  platform       = "aws"
  aws_region     = "us-west-2"
  aws_account_id = "123456789012"
  workspace_id   = "wrkspc_01AbCdEf23GhIj"
}
```